At a commercial greenhouse, an agent keeps changing irrigation schedules that the growers just corrected. The on-call developer wants its access cut and considers shutting down the whole tool server.

A narrower step exists when Keycloak accepts the workload authorization grants of a self-hosted Claude Managed Agents deployment. Each agent and subagent has its own user in the realm, so the Keycloak administrator disables each user that the deployment's operator names.

The effect can lag. A token that was already issued can work for 5 more minutes, so the growers may see further changes in that time. The exception is an MCP server that introspects the token each time. Introspection uses a second Keycloak client with **Client authentication** on and **Standard Token Exchange** off, and each scope names that client in **Included Client Audience** on a second **Audience** mapper.